# Troubleshooting: No Live Text from a Subagent in Claude Managed Agents

**Symptom.** In a Claude Managed Agents multiagent session (beta, `managed-agents-2026-04-01`), you requested live previews, the text deltas sent while a model generates, but nothing from a subagent shows up.

**Cause 1: you are listening on the session stream.** Each agent runs in its own thread, and previews are scoped to the thread that produces them. The session-level stream previews only the primary thread, where the coordinator runs. A child's previews are never cross-posted there, and no parameter changes that. Open the child's own stream, which takes the same `event_deltas[]` parameter as the session-level one:

```
GET /v1/sessions/{sid}/threads/{tid}/stream?event_deltas%5B%5D=agent.message
```

Here `{sid}` is the session id and `{tid}` is the subagent's thread id.

**Cause 2: the subagent only reports back.** If the opt-in is correct and the thread is the right one, look at what the worker actually emits. Plain assistant text is the only thing that previews. The reply a subagent gives its coordinator travels as an `agent.thread_message_sent` event, which is never previewed. A worker whose entire output is that report produces zero deltas.

**Fix for cause 2.** Change the subagent's prompt so that it writes its answer as an ordinary assistant message in its own thread first, and reports to the coordinator only afterward. The ordinary message is what the preview stream shows.

**How to tell them apart.** Check the URL first. A path without `/threads/{tid}/` points to cause 1. When the path is right and the child's stream carries `agent.thread_message_sent` with no assistant text before it, the prompt is what needs changing.